Each `workflow_run.error` in Claude Managed Agents (beta) stands for either an error of a workflow run or a start that the server refused. It arrives on sessions whose agent has dynamic workflows turned on and includes `error` (`Error` in C# and Go) along with `workflow_run_id`. When no run was created, the ID is `null`, which SDK languages represent differently:

| Language | Value |
| --- | --- |
| Python | `None` |
| Ruby | `nil` |
| Java | `Optional.empty()` |
| Go | `""` |